**`Failed to fetch version from downloads.claude.ai`**

`Failed to fetch version from downloads.claude.ai` is a Claude Code install error that states its reason at the end of the message. When that reason is a certificate error, for example `unable to verify the first certificate`, treat it as a TLS or SSL connection problem and apply those fixes. Every other reason points to the network, so check your network connectivity.